Henrik is authorized to handle rights matters for a playwright, and he is traveling with only a laptop when he finishes a complaint about a Claude user copying one of her scripts. With no printer nearby, he assumes he must wait until he is home to sign in ink.

He does not need to wait. A written copyright infringement claim to Anthropic must carry a signature, but that signature can be either physical or electronic. What matters is whose it is: the signer must be the person authorized to act on behalf of the owner of the copyright interest. Since Henrik holds that authority for the playwright, he can sign electronically and submit the notice through the form linked in the Anthropic Privacy Center article on reporting copyright infringement. The signature is one of six required items, so the rest of the claim must be complete too.